**`sshHostAllowlist` in Claude Desktop: one list, set in both places**

`sshHostAllowlist` is the managed setting that limits which hosts Claude Desktop's SSH sessions can reach. Claude Desktop v3.1623.0 or later reads it from server-managed settings and from Claude Code's MDM policy or managed settings file on the computer, and a host normally has to match each list. Users aren't always held to both, though. Exceptions include the period after launch before server-managed settings are fetched, a sign-in to another organization or a personal account, and merged managed sources. Administrators should therefore set an identical list in server-managed settings and on every computer.